**`error_code` can be absent on a thread's 400 error**

Not every 400 error on a Claude Messages API request with `thread` includes an `error_code`. Message threads (beta) have two example cases, both on continue requests, which send only the new messages. One is a missing `previous_message_id`. The other is a request that includes `system` or `tools`, values the thread already keeps from its create request. A well-formed continue request leaves those two fields out and sets:

```json
"thread": {"type": "continue", "previous_message_id": "<previous id>"}
```